**Tool list for k-ID's neimo. plugin? How many, and what names?**

The Claude marketplace listing for neimo., k-ID's regulatory research assistant for children's digital safety, shows 15 tools:

```
compare_regulations
discover_sections
fetch_source_content
get_metric_glossary
lookup_legal_horizons
lookup_market_insights
lookup_online_safety_resources
lookup_recent_updates
lookup_regulation
lookup_regulation_events
lookup_state_laws
market_profile
search_kb_semantic
search_primary_sources
submit_feedback
```

Seven of the 15 names begin with `lookup_`, and two begin with `search_`, namely `search_kb_semantic` and `search_primary_sources`. The remaining six are `compare_regulations`, `discover_sections`, `fetch_source_content`, `get_metric_glossary`, `market_profile`, and `submit_feedback`. Note that `lookup_regulation` and `lookup_regulation_events` are two separate tools with similar names.